**`claude plugin eval`**

`claude plugin eval` is a Claude Code command that runs eval cases written by the developer of a Claude plugin. It compares Claude's results with the plugin against Claude's results without it. Each run is a real model call, so it counts against your plan's usage or your API bill.

```
claude plugin eval
```